Delegated administration of Claude Tag, available on Enterprise, comes in two forms that an Owner can grant. A Claude Tag admin is a member given the `Claude Tag Admin` permission, and administers most of Claude Tag. A channel manager takes on the setup of the Slack channels assigned to them. Take care when the person is an Admin today: granting the permission means changing their role to Custom, which removes them from the built-in Admin role, so other permissions have to be added for them.